**Q: I switched from my personal Claude account to my work one in the app, and my Claude Code Remote Control session died. Shouldn't it carry on under the new account?**

It won't carry on. Remote Control stops when the app running the session signs in to a different Claude account, and Claude Code reports `Remote Control stopped — the app running this session is now signed in to a different Claude account`. Signing out has the same effect, with the message `Remote Control stopped — the app running this session is signed out of Claude`. Claude Code treats both as authentication errors, and in both cases the account state that matters is that of the app running the session.